The founder of a small software firm has an idea that needs more room than a social media update allows. He wants a piece for the company website with distinct sections and enough length to explain his reasoning.

The `write-blog-post` skill in TechWolf's Content Studio plugin writes or develops a blog post. It is used for blog content at any of four stages: writing, drafting, developing ideas into drafts, or editing. Its posts are longer-form than LinkedIn posts, at 800-1200 words with section structure, which suits his need for space and organization. Since he has only an idea so far, he would ask for it to be developed into a draft. Revising that draft later also falls to `write-blog-post`, because editing is among its listed uses.